Building a console utility or a command-line interface (CLI) tool in Dart raises questions about how to structure the entrypoint, how to handle exit codes, how to route streams, how to spawn subprocesses and which architectural patterns to follow. The Dart and Flutter plugin for Claude addresses these topics in one of its skills, and the name of that skill is `dart-build-cli-app`.